**Maintenance checklist for an openshell-policy host**

This list covers routine care of a sandbox host running the openshell-policy reference from anthropics/claude-quickstarts, where Claude Managed Agents sessions execute in NVIDIA OpenShell sandboxes behind a gateway.

**Clear out old sandboxes on a schedule.** Nothing deletes the sandbox of a finished session, since its `/workspace` is what lets the session carry on. The audit collector, which records the connections OpenShell allowed or denied, keeps one stream open for every sandbox that exists, and the gateway permits 1,024 on a connection.

**Give `state/` its own volume and watch it.** Allowed requests are logged without a cap. Every connection to a host that no rule names also adds a `gateway_draft` line to the ledger, and those lines do not count toward the breaker that stops misbehaving sessions. When the disk fills, `agentpolicy stop` still halts what is running and says the stop is not recorded, while everything else that writes the ledger fails.

**Build your own alerting.** None is included. A proposal left for a person, a tripped breaker and a dead collector each appear only as a line in a file or a terminal. Watch the ledger for these entries, and put the services under a supervisor that restarts them:

```
"action": "escalate"
"kind": "stop"
"kind": "audit_gap"
```

**Plan gateway upgrades.** OpenShell's Docker driver stops every sandbox when the gateway shuts down, and each worker's connection passes through the gateway. The log buffer is lost too, leaving a gap for every followed sandbox, and shrink, the step that trims unused grants, refuses any window with a gap. Stop the poller, wait until workers are idle, restart the gateway, and run these before starting the poller again:

```sh
make test
make check
make enforce-check
```